A cloud engineer at a fitness startup signs developers in through Amazon Cognito. Her container template has long carried the shortcut `.amazonaws.com` in `NO_PROXY` so that AWS traffic skips the company proxy. Now she is setting `oidc.use_proxy: true` and `CLAUDE_GATEWAY_IDP_CONNECT_BY_HOSTNAME=1` so that the Claude apps gateway (v2.1.331 or later) hands her proxy the identity provider's hostnames rather than IP addresses.

The shortcut has to go. Connecting by hostname requires the hosts in the identity provider's discovery document to stay out of the bypass lists, and `.amazonaws.com` matches Cognito. With Cognito as the identity provider, she rewrites the AWS entries in both `NO_PROXY` and `no_proxy` as full hostnames. Her proxy must also refuse names resolving to loopback, unspecified, link-local or cloud metadata addresses, which the gateway no longer checks for these requests.